**Can I name my MCP App view's tool "add item", with a space?**

No. The name of an app tool, a tool your view registers so Claude can change what's on screen, may contain only letters, digits, `.`, `_`, and `-`. It can be up to 128 characters long and has to be unique within the view. If a name breaks any of these rules, Claude doesn't receive that tool.

Use a name such as `add_item`, and put the readable wording in the tool's `title`, for example "Add item". The approval prompt shows the user the `title` and falls back to the `name` only when no `title` is set.